Duvo builds AI agents that run procurement, supply chain and category management processes. The agents operate across ERPs, supplier portals, spreadsheets, email and even phone calls. Anthropic's Founder's Playbook describes Duvo as built entirely on Claude, using the Agent SDK to orchestrate across workflows in which every API call runs under Anthropic's Zero Data Retention mode.